**Sending back an empty reply mode in a Claude Tag update**

A script that reads a Slack workspace's stored settings through the beta Claude Tag API for Claude Enterprise organizations will find an empty value for how Claude participates, because workspaces never store one. Including that empty value in an update leaves the setting as it was. A channel with no stored mode treats it the same way. The field is `reply_mode` and the value is `null`, which the API accepts without effect on those two targets only; a channel holding a mode refuses it.